**Q: I'd like to code a summary-based document index around Claude. How does the Cookbook structure it?**

The Claude Cookbook guide "Summarization with Claude" (August 7, 2024) implements Summary Indexed Documents, its document-level approach to Retrieval-Augmented Generation (RAG), as a Python class named `LegalSummaryIndexedDocuments`. The constructor takes a Claude client and keeps two lists: `self.documents`, a list of dicts, and `self.summaries`, a list of strings.

```python
class LegalSummaryIndexedDocuments:
    def __init__(self, client):
        self.client = client  # Claude client
        self.documents: list[dict[str, str]] = []
        self.summaries: list[str] = []

    def add_document(self, doc_id: str, content: str):
        self.documents.append({"id": doc_id, "content": content})
```

You add each document by calling `add_document` with an ID and the text, both strings. The class's `generate_summaries` method then fills `self.summaries` with one summary per document.